**I'd like our team leads to maintain their own groups in Claude Enterprise, so I was going to give them Identity & Access at Manage. Any downside?**

Yes, a significant one. A custom role with the Identity & Access admin area set to Manage can create and edit groups and also roles, and that includes the definition of the very role its members hold. A team lead with this permission could edit that role and expand their own access beyond what you intended.

Keep Identity & Access at Manage for trusted security and IT administrators. It isn't a good fit for a broad set of team leads unless you trust each of them at that level.